**Running the default agent tools in Daytona containers**

A managed agent's six default tools (`bash`, `read`, `write`, `edit`, `glob`, `grep`) need no changes to run on Daytona, because a sandbox there is a full Linux container. A working example that relies on this creates one sandbox per session and is triggered by a webhook. It is the Daytona self-hosted sandbox demo, found in the GitHub repository anthropics/claude-quickstarts under `managed-agents/self-hosted-sandboxes/daytona/`.